For a person who wants to put a question to Claude from Telegram, Discord, or iMessage on their phone while the work stays on their computer, the Claude Code feature that fits is Channels. Remote Control also keeps execution on the local machine, but with it you drive the session from the Claude app for iOS or Android. With Channels, the request goes through one of the three messaging services instead.